The wage-hour-qa skill in Anthropic's employment-legal plugin (anthropics/claude-for-legal) says that final-pay timing differs in many states between termination and resignation. For "When is final pay due?", it directs Claude to research the applicable state rule, including that difference and whether waiting-time or late-pay penalties apply. The question "Do we have to provide meal/rest breaks?" gets similar handling: Claude researches the state rule and any penalty-pay consequence for missed breaks.